`sessions.resources.add()` in Claude Managed Agents does not accept the `memory_store` resource type. A memory store, the public beta collection of text documents that persists across sessions, can therefore be attached only when the session is created. The place for it is the `resources` array passed to session creation, as in this Python SDK call:

```python
session = client.beta.sessions.create(
    agent=agent.id,
    environment_id=environment.id,
    resources=[{"type": "memory_store", "memory_store_id": store.id}],
)
```